`docs/CHEATSHEET.md` is a reference card included in the anthropics/agent-sdk-workshop repository, Anthropic's Agent SDK workshop. It lists every SDK pattern on one page. The workshop recommends keeping it open while extending the repo with the recipes in `extend/`, which apply patterns from the guided demo and breakouts to tasks such as adding a tool, a sub-agent or a new breakout.